Ninety-nine of every hundred unbudgeted tasks finish at or below a certain token count, and that count is where a developer begins when choosing how many tokens Claude should be told it has. From this 99th-percentile figure, trials go up or down. Expect a trade: on coding, measured cost per task shrank proportionally far more than pass rate, which slipped a few points, though each further squeeze cost more passes. The setting being tuned is the Claude API's task budget, in beta and absent from some current models.